**Here's my scenario. We uploaded a contract in March, our key took effect in April, and we attached a spreadsheet to a message in May. What's encrypted with what?**

Sort each item by when it was written. With customer-managed encryption keys (CMEK) on Claude Platform, data written before your key takes effect stays encrypted with Anthropic's key, which covers the March contract. The May message content and its spreadsheet are encrypted with your key. It makes no difference whether the spreadsheet was sent inline with the request or uploaded with the Files API, since both routes are covered. Backups and snapshots inherit the key as well. The date that counts is when the key takes effect.